# Timeline: a first webhook subscription under MCP Events

This sequence follows a client, its receiver and a server through the verification handshake of the Model Context Protocol (MCP) Events extension (SEP-3415, created 2026-10-05, status Final).

**Before the call.** The client produces the signing secret, which SDKs SHOULD draw from a cryptographically secure random generator (CSPRNG), and registers it with the receiver. Servers never generate secrets. No subscription `id` is attached to this one yet.

**The call starts.** The client sends `events/subscribe` with the required `delivery.secret`. The server MUST refuse it unless it is `whsec_` plus base64 decoding to between 24 and 64 bytes.

**The challenge arrives.** Still inside that call, the server POSTs a signed control envelope:

```json
{"type":"verification","challenge":"<nonce>"}
```

Its `X-MCP-Subscription-Id` header names an `id` unknown to the receiver. The receiver therefore tries each registered secret still lacking an `id`. An endpoint that did not originate the secret finds no match.

**The receiver answers.** Only if a secret verifies does it reply with a `2xx` body:

```json
{"challenge":"<nonce>"}
```

It MAY bind the header's `id` to the matching secret now, without waiting for the subscribe response. Returning a retryable status does not help at this step, as that guidance applies to event deliveries. A non-`2xx` reply ends the `events/subscribe` call with `CallbackEndpointError`.

**Afterwards.** The server caches the result per `(principal, url)`, as it also does for an allowlist hit or well-known match. While the entry lasts, the same principal can refresh, or subscribe to that URL with other `arguments`, and trigger no further challenge, so varied `arguments` cannot multiply POSTs at a victim. A different principal using that URL gains nothing from the entry and must be verified separately.